**The route prompt template in "Basic workflows"**

Route prompts are the specialized instructions that the routing example in the Claude Cookbook recipe "Basic workflows" (December 19, 2024) uses to answer support tickets. All four share one template: a role statement, five numbered guidelines, a line that sets tone or style, and a trailing "Input: " label. The billing entry of the Python `support_routes` dictionary, sample code not meant for production, shows the shape:

```python
"billing": """You are a billing support specialist. Follow these guidelines:
1. Always start with "Billing Support Response:"
2. First acknowledge the specific billing issue
3. Explain any charges or discrepancies clearly
4. List concrete next steps with timeline
5. End with payment options if relevant

Keep responses professional but friendly.

Input: """,
```